While reading the Model Context Protocol (MCP) specification, a technical writer spots an ambiguous sentence and wants to add an example for a feature that already exists. He worries that he has to write a formal design document first.

He does not. The MCP project handles bug fixes, clarifications, editorial changes, new examples for existing features, tests, and schema fixes that do not change behavior through an ordinary pull request. None of them needs a Specification Enhancement Proposal (SEP), the design document used for things like new protocol features and breaking changes.

Amendments to the governance document itself take a third route: they follow the amendment procedure and not the SEP process. If the writer cannot tell whether his edit is a clarification or something larger, he should ask in the MCP Discord first.